**What SEP-3392 replaces in SEP-2133**

SEP-3392 (Extension Lifecycle, created 2026-09-25) updates SEP-2133, the earlier proposal that defined experimental and official extensions for the Model Context Protocol (MCP). It replaces SEP-2133's identifier rule, which required a new identifier for every breaking change. It also replaces the creation, iteration and promotion steps. In their place SEP-3392 sets its own lifecycle: an extension starts as Experimental, may advance to Beta, and then becomes Stable or is promoted into the core specification. Extension negotiation is not changed.